**Q: What order should teardown follow so an agent's final memory writes survive? Self-hosted Claude Managed Agents, sessions with a memory store.**

Give the sandbox time to save, since changes it hasn't saved can't be recovered after deletion. Each time you delete such a session:

1. Point your client at your own server. In cURL samples, swap `https://api.anthropic.com` for `$ANTHROPIC_BASE_URL`, or your credential goes to Anthropic.
2. Wait for the session to leave the `running` state, because the server can refuse to archive it before then.
3. Copy the `/workspace` files that you want. Archiving removes the volume.
4. Archive the session.
5. Let 2 minutes pass, then delete the session.